# Errata for an internal EFS onboarding slide deck

Four slides in an onboarding deck misstated how Enterprise Frontier Safeguards (EFS, in beta) is set up on Claude Models on Google Cloud (Anthropic managed). The corrections follow.

**Slide 3 said:** "**View** on the Verification Portal's EFS card means we have to submit an application."
**Correction:** **Apply** is the label that calls for an application. **View** shows that the company applied earlier. Open the application's page and click **Finish setup** to reach the terms; when that button is absent, wait for the decision. If the portal can't be opened, or nothing here accounts for the missing access, go to the Anthropic account team or support.

**Slide 6 said:** "Reuse the bucket's key as the customer-managed key and attach it right after registering."
**Correction:** The bucket's key is made along with the bucket, and the customer-managed key must be a separate one. Create it in Google Cloud KMS and register it with Anthropic under **Encryption keys**, using the **Claude Platform** tab of the key instructions. Halt before **Attach the key to a workspace**.

**Slide 8 said:** "**Safety Case and Transcript storage** can stay empty, or be emptied later."
**Correction:** Neither is possible. Choose your bucket under **Sealed Safety Data storage** and that same bucket under **Safety Case and Transcript storage**. An empty second setting makes the save fail, and a saved bucket can't be cleared from it while the workspace remains on EFS.

**Slide 9 said:** "Every organization ticks a one-time box about health data."
**Correction:** The required checkbox about protected health information appears for organizations that already have EFS access and hold both a Business Associate Agreement (BAA) with Anthropic and a Legacy Zero Data Retention (ZDR) arrangement. The Claude Console shows it each time EFS is turned on for a workspace.